**Q: How does "Find colleagues" in Apollo's enrich-lead skill keep results to one company?**

It sets a company filter on a people search. "Find colleagues" is one of four next actions that the Apollo plugin's enrich-lead skill offers after showing a contact card. When the user selects it, the skill has Claude search for more people at the same company with the tool `mcp__claude_ai_Apollo_MCP__apollo_mixed_people_api_search`, with the parameter `q_organization_domains_list` set to that company. If you had just enriched someone at Notion, for example, the action would look for other people at Notion. The skill uses the same search tool earlier for ambiguous input and failed matches.